Customers of a restaurant menu-writing service can bring their own cloud account. Its developer standardized on Claude Opus 5.5 and wants to label a "quick draft" button correctly for each hosting choice instead of testing every account by hand.

The button maps to fast mode, which gives up to 2.5x higher output tokens per second at premium pricing. For Claude Opus 5.5 it is available through both the Messages API and Managed Agents on the Claude API and on Claude Models on Google Cloud (Anthropic managed). There, `speed: "fast"` goes on the request or on the agent's model object. Microsoft Foundry (hosted on Azure) has it through the Messages API, using a deployment of the model whose ID ends in `-fast` and no `speed` parameter. The button should stay hidden on Claude Models on Google Cloud (Google managed) and Microsoft Foundry (hosted on Anthropic), which do not list it for this model.